Dispatchers at a landscaping firm complain that their scheduling assistant is slow. Before it answers, it checks the crew roster, then the forecast, then equipment bookings, and the dispatcher sits through each wait in turn.

Parallel tool calling in the Messages API fits this problem. Claude can ask for several independent tools in one response, and the developer's code can run them together, so the user no longer waits for each call in sequence.

A Claude Academy demo measured the difference. Recorded in September 2026 on Claude Sonnet 5 (`claude-sonnet-5`), it checked a job site with three independent lookups: project status, site weather, and permit state. One tool call at a time took 19.9 seconds, while parallel tool calls took 10.8 seconds. Results may differ on newer models. Running calls together is usually safe when they only read data and don't depend on each other.